To size prompts for her translation agency's review tool, Ingrid has been dividing character counts by a number she once picked. She would like a real figure before a request goes out and the actual usage afterwards.

The Claude API's token counting gives the first. In the Anthropic Python SDK, `client.messages.count_tokens` takes the model and messages, and `.input_tokens` holds the result. After an extended thinking request, the response's `usage` object gives the second:

```python
import anthropic

client = anthropic.Anthropic()
messages = [{"role": "user", "content": "Review this translation: ..."}]

before = client.messages.count_tokens(model="claude-sonnet-5-5", messages=messages)
print(before.input_tokens)

response = client.messages.create(
    model="claude-sonnet-5-5",
    max_tokens=16000,
    thinking={"type": "adaptive", "display": "summarized"},
    output_config={"effort": "xhigh"},
    messages=messages,
)
print(response.usage.input_tokens, response.usage.output_tokens)
```

On Claude Sonnet 5.5, `output_tokens` includes the full thinking as well as the answer. In a Claude Cookbook run, the advance count and the reported input usage were both 102.